Why would a calendar agent print what looks like a booking call while nothing gets booked? If the agent uses Claude Opus 5 on the Claude API with thinking off, the call may have been written as ordinary text. Text is never run as a tool call, and the stray call then carries forward in the history into subsequent turns. The cure is to stop sending `{"type": "disabled"}` and let the model use adaptive thinking, `{"type": "adaptive"}`, with effort set lower than before.